# Worked example: a custom-named Foundry deployment and Claude for Outlook

A company uses Foundry direct, the connection path in which the Claude Office add-in calls its Microsoft Foundry resource with no gateway in between. An admin deployed Claude Opus 5 as `mail-assistant` and listed that name in the manifest's `available_models` key. Outlook users see no model menu.

**Diagnosis.** Claude Opus 5 is a model that Outlook supports, but the deployment name rules it out. Claude for Outlook ignores every Foundry deployment that lacks a default name, and an entry in `available_models`, whether in the manifest or the bootstrap response, doesn't override that. The default names for supported models are:

```text
claude-opus-4-7
claude-opus-4-8
claude-opus-5
claude-opus-5-5
claude-sonnet-5
claude-sonnet-5-5
```

**Repair.** A Foundry deployment's name can't be changed, so `mail-assistant` can't be renamed. The admin creates a new deployment of the model and keeps the default name, `claude-opus-5`.

**Rollout.** On Foundry direct, the add-in checks which models are deployed only at the moment it connects, so people who signed in earlier won't see the new deployment in a menu. The admin asks each Outlook user to send a message first, picking another model if a menu is showing. Anyone whose message works and who doesn't need the menu can stop there.

Everyone else needs a new sign-in. Before asking for it, the admin explains the cost: logging out removes the user's saved Outlook conversations, their writing style, and what Claude has learned about their writing. After that notice, those users log out and sign in again, and the add-in checks the resource's deployments afresh.